The founder of a small software firm has been ordered to hand over years of records in someone else's lawsuit, and she asks whether the whole demand can be thrown out and who would prepare the paperwork. The tool for challenging it is a motion to quash, and the subpoena-triage skill in the litigation-legal plugin of Anthropic's claude-for-legal repository does not make that motion. It only surfaces the option. The triage file records a motion-to-quash window among its key fields, and its recommendation addresses whether to move to quash. The skill stops there because the motion is legal work that requires jurisdiction-specific analysis. For a non-lawyer like the founder, the skill also asks whether an attorney has reviewed the matter, and it does not proceed toward any substantive response, a motion to quash included, without an explicit yes.